**`client.Beta.Bedrock.MemoryStores.MemoryVersions` (Anthropic Go SDK, beta)**

`client.Beta.Bedrock.MemoryStores.MemoryVersions` is the beta service in the Anthropic Go SDK that gives access to the versions of memories in a Bedrock memory store. It has three methods: `Get` retrieves one version, `List` returns the versions in a store, and `Redact` redacts a version. The service has no `New`, `Update` or `Delete` method.

```go
client.Beta.Bedrock.MemoryStores.MemoryVersions.Get
client.Beta.Bedrock.MemoryStores.MemoryVersions.List
client.Beta.Bedrock.MemoryStores.MemoryVersions.Redact
```